**I'm new to the Anthropic Terraform provider. What's the minimum I must fill in for `anthropic_beta_claude_tag_bundle_target`, and can I edit those values later?**

Two arguments are marked required on this resource, which attaches one Bundle to one Slack channel or workspace. The first is `bundle_id`, a String holding the Bundle's identifier, which starts with `capp_`. The second is `type`, also a String, and its available values are "slack_channel" and "slack_workspace".

You can edit them in your configuration, but neither one can be updated in place. When `bundle_id` or `type` changes, Terraform replaces the resource: it destroys the existing one and creates it again. Switching `type` from "slack_channel" to "slack_workspace" is therefore a replacement, and so is pointing `bundle_id` at a different Bundle.